**How do I show Claude Code a particular file and a screenshot of an error dialog? I'm on a Mac and Cmd+V does nothing for the image.**

For the file, there's no need to paste its contents. Type `@` followed by the path, which tab-completes, and the file you mention is read before Claude responds.

For the screenshot, either drag the image into the terminal or press Ctrl+V. On a Mac the key really is Ctrl, not Cmd. Cmd+V pastes text, which explains why your image never arrived. Adding images to a Claude Code prompt this way works for error dialogs like yours, and also for UI mockups and whiteboard photos.